**Delete the old CA's Secret on Helm (Claude Enterprise MCP tunnels)**

"Delete the old CA's Secret on Helm" is the final step when you replace a certificate authority (CA) and key that you supplied to a Claude Enterprise MCP tunnel. It runs in each cluster and removes the Kubernetes Secret whose name you recorded earlier from `certificates.caSecret`, plus any unused new Secret left over because a step was repeated. Two Secrets stay in place: `mcp-tunnel`, and whichever Secret the Helm value `certificates.caSecret` now names.